Over several releases, a genealogy storytelling site has ended up with features pinned to different Claude Opus and Sonnet versions. Its developer wants one pre-send size check for all of them and wonders whether older versions need a fallback path.

On the Claude API, all active models support token counting, the `messages/count_tokens` method that returns a request's input tokens before sending. The supported models in these two families are:

* Opus: `claude-opus-5-6`, `claude-opus-5-5`, `claude-opus-5`, `claude-opus-4-8`, `claude-opus-4-7`, `claude-opus-4-6` and `claude-opus-4-5-20251101`
* Sonnet: `claude-sonnet-5-6`, `claude-sonnet-5-5`, `claude-sonnet-5` and `claude-sonnet-4-6`

One function can serve every feature, as long as it passes each feature's own model ID in `model`. That detail matters because Claude 4.7 and later models use a newer tokenizer that produces approximately 30 percent more tokens for the same text than earlier models, with the exact increase depending on content and workload shape.